A Ruby script that submits a Claude API Message Batch in the evening may not see it finish before the script exits, because a batch is allowed as long as 24 hours to process. A later run needs a way to refer to the same batch. The value to persist is `batch.id`, taken from the object returned by `client.messages.batches.create`.

```ruby
saved_id = File.read("last_batch").strip # batch.id, written by the earlier run
client.messages.batches.retrieve(saved_id).processing_status
```